**Q: I assumed that code only counts as a service account if it uses Workload Identity Federation. True?**

That is one of two routes. In a Claude Console organization, the kind used to build with the Claude API, a service account is an identity for a program instead of a person. Code acts as a service account when it uses either of these:

- Workload Identity Federation
- A service account key

A data pipeline that authenticates with a service account key is acting as a service account just as much as one that uses Workload Identity Federation. In both cases the identity calling Claude represents the program itself rather than a human member of the organization.